**Worked example: automatic payment retries and the Stress-Tester review**

Suppose a team is about to turn on automatic payment retries, so that a payment attempt that fails is tried again without a person stepping in. The description of the skill `what-if-the-stress-tester-built-this` names this situation. It says to load the skill before enabling automatic payment retries, repeated sends or similar feedback loops, so the team loads it while the retries are still switched off.

The skill belongs to "What If the Stress-Tester Built This," a Claude marketplace plugin on claude.com made by Lex from SigmaStudioz. The plugin's listing says that it runs the worst day before a plan is trusted, and that it gives a plain-verdict review when asked to have the Stress-Tester take a look. The team therefore asks to have the Stress-Tester take a look at the retry plan.

The listing names six parts of the review. The questions paired with them here are illustrations for this retry case.

- **The damage in numbers.** How large is the harm on the worst day, stated as a figure?
- **The feedback loop that grows the damage.** What cycle makes the retries add to the harm?
- **A circuit breaker with a trip point.** What mechanism halts the retries, and at what threshold does it act?
- **Bad-day rules written while calm.** Which rules are set down now, ahead of any trouble?
- **The plain honest check first.** Which straightforward check comes before the rest?
- **Who holds the stop.** Who is able to halt the retries?